**Finding out how many tokens a Claude Code session consumed**

After Claude finishes a task in Claude Code, you may want the number of tokens that session spent, for example to see what a given effort level cost. One slash command displays it. Look for the token total for the session, and expect the other parts of the display to vary by plan, so a colleague's screen may not match yours. Earlier sessions are not part of that session figure. The command to type is `/usage`.